Price estimates work in a window cleaning company's Claude chatbot, but the saved history now mixes customer-friendly sentences with the machinery of the price lookup. The Python developer has been deleting those entries by hand before demos.

No deletion is needed. In Anthropic's customer support guide, the `ChatBot` class stores ordinary turns as strings. The turns of a tool call hold content blocks instead: the assistant's `tool_use` response, in which Claude requests a tool, and the user message carrying the `tool_result`. The Streamlit app uses that difference as its filter:

```python
for message in st.session_state.messages[2:]:
    # ignore tool use blocks
    if isinstance(message["content"], str):
        with st.chat_message(message["role"]):
            st.markdown(message["content"])
```

Only string content is rendered, under the role stored with the message. Tool entries remain in `st.session_state.messages` but never appear on screen.